**What a 25 percent or 2x premium on Claude input tokens pays for**

A charge of 25 percent above the base input token price is what the Claude API bills for storing prompt content for five minutes of minimum lifetime, and double the base price buys an hour. Both are cache write prices in prompt caching. Later requests that reuse the stored content pay the cache read rate, which is only a fraction of base input pricing and depends on which Claude model handles the request. Anything left uncached stays at the ordinary input token rate.